**Q: Do I have to spell out exact rules before Claude Tag will speak up unprompted, or can I keep it loose?**

Either approach works, because how proactive Claude Tag is in a channel is up to you. The specific route is to give Claude a job in the channel that describes which messages it should pick up without being @-mentioned. The loose route is to tell Claude to chime in whenever it has something useful to add. Detailed rules are therefore optional. Choose the job description when you know which messages you want handled, and the open invitation when you're happy for Claude to judge usefulness itself.